totalVI, PeakVI and MultiVI each have a row in the model selection guide of the scvi-tools skill, which ships with Anthropic's Bio-Research plugin. The guide matches totalVI to CITE-seq data, which combines RNA and protein, for multi-modal integration and protein denoising. It matches PeakVI to scATAC-seq data for chromatin accessibility analysis. MultiVI is its model for multiome data, which combines RNA and ATAC, with joint modality analysis as the primary use.